**How to add a "format" prompt to a Python MCP server**

These steps add a prompt, a reusable set of instructions that clients can request, to a Model Context Protocol (MCP) server written in Python. The code assumes that the server object `mcp` and `Field` are already available in the file.

1. Import the base message types, which include `base.Message` and `base.UserMessage`:

```python
from mcp.server.fastmcp.prompts import base
```

2. Write a function under the `@mcp.prompt()` decorator. Give the prompt a `name` and a `description`, and return a list of messages that forms the complete prompt:

```python
@mcp.prompt(
    name="format",
    description="Rewrites the contents of the document in Markdown format."
)
def format_document(
    doc_id: str = Field(description="Id of the document to format")
) -> list[base.Message]:
    prompt = f"""
Your goal is to reformat a document to be written with markdown syntax.

The id of the document you need to reformat is:

{doc_id}

Add in headers, bullet points, tables, etc as necessary. Feel free to add in extra formatting.
Use the 'edit_document' tool to edit the document.
"""

    return [
        base.UserMessage(prompt)
    ]
```

3. Check how the parameter is wired. Each parameter of the prompt is a function argument described with `Field(description=...)`. Here `doc_id` is the only one, and the f-string places its value into the prompt text at `{doc_id}`.

4. Try the prompt in the MCP Inspector. Go to the Prompts section, select `format`, and provide the required parameter, for example `outlook.pdf` as `doc_id`. The Inspector then displays the generated messages that would be sent to Claude. For this function, the result is one message with the role "user".